**Q: What should a commerce agent's tool actually return? The raw API response?**

Usually something trimmed and reshaped. Anthropic's guide to effective commerce agents (September 2026) treats tool results as context, so a tool should return the fields the model reasons with and drop everything else. The usual offender it names is an image URL on every search row.

Where needed, reshape the raw response inside the tool, and append a next step when the data doesn't make one obvious. Errors are where this matters most, because the model benefits from instructions more than from codes. Instead of a generic 403, the guide suggests returning an instruction such as "Include a product ID when querying availability."